The head of talent at a software startup has four things on his list: check how hiring is going, pull up some applications, find strong candidates from earlier searches, and update many records at once. His team keeps its recruiting data in Gem, and he would rather ask for these things in ordinary sentences.

Gem's listing in the Claude marketplace names those same four jobs. It describes the Gem MCP, the connection that gives Claude tools for working with Gem data, and says that with it "you can query hiring analytics, pull applications, rediscover past talent, and take bulk actions in natural language." According to the listing, he can phrase each of these requests in plain words from Claude.

He starts at claude.com/marketplace/plugins/gem and selects "Add to Claude" to connect Gem with Claude.